# Design note: where personal MCP servers should live in Claude Code

**Context.** A developer on macOS uses MCP (Model Context Protocol) servers, which give Claude extra tools, in the Claude Desktop chat app. She now wants them in the Claude Code CLI, along with a docs server available in every project.

**Servers from the chat app.** The Claude Desktop chat app and Claude Code are separate apps. The chat app's servers sit in `claude_desktop_config.json`, and `claude mcp add-from-claude-desktop` copies them into the CLI. That command is for macOS or WSL.

**The docs server.** Add it at user scope:

```bash
claude mcp add --scope user --transport http claude-code-docs https://code.claude.com/docs/mcp
```

**Rejected: the default local scope.** A local-scoped server belongs to the project where it was added, meaning the repository root or, outside git, the exact directory. Opening a different project could then leave `/mcp` showing `No MCP servers`, and she would have to re-add the server from there. User scope is not tied to a project.

**Rejected: a hand-made file at `~/.claude/mcp.json`.** Claude Code does not read that path, nor `~/.claude/.mcp.json`, `~/.claude/config/mcp.json` or `%APPDATA%\Claude\mcp.json`. Servers placed there never appear in `/mcp`. The correct files are `~/.claude.json`, where `--scope user` writes under the `mcpServers` key, and `<project>/.mcp.json` at the project root for project-scoped servers.

**Other surfaces.** This note covers the CLI, but every Claude Code surface can connect to MCP servers. The Claude Code desktop app adds them through its Connectors UI, and VS Code and cloud sessions can connect to them too.